### Saving text to a file: which Python Agent SDK tool does it

When an agent built on the Python Agent SDK needs to save text to disk, the call has to say where the text goes and what the text is. The location is an absolute path passed as `file_path`, and the text is a string passed as `content`. Those two keys are the whole input of the `Write` tool. A call that saves a short script could carry this input:

```python
{
    "file_path": "/home/dev/project/hello.py",
    "content": "print('hello')\n",
}
```